**Can I hard-code the list of result codes for MCP issuer registration events and throw an error on anything else?**

Avoid that, because the list isn't closed. New `result_code` values may be added over time to the `mcp_server_managed_auth_issuer_registered` activity returned by the Compliance API's `GET /v1/compliance/activities`. This activity records an administrator asking an MCP server's authorization server to trust an identity issuer for enterprise managed authorization (auto-connect). When your code meets a value it doesn't recognize, fall back on the activity's `outcome` field. An unknown code alongside "refused" should be handled as a refusal, one alongside "success" as an accepted issuer, and one alongside "unconfirmed" as a case in which the issuer may or may not be trusted.